An architect's assistant has a street address for a Brooklyn lot and a folder of city records about it. The trouble is that the records don't label the place the same way. One uses the address, another a number for the tax lot, and a third files things under a district. He wonders whether these can be tied together without matching them by hand.

This is a job that Akil — New York City, a plugin that brings the city's public records into Claude, says it helps with. According to its listing, Akil helps connect records using four kinds of keys: addresses, tax-lot IDs, districts, and source-specific identifiers, meaning the IDs that belong to one particular source of records. With Akil connected, the address and the tax-lot ID in his folder are both keys it works with.